**Request headers**, in the Claude Console form for an OpenTelemetry destination, defines headers that the Claude API attaches to each request it sends to your observability platform. A typical entry is the platform's API key header. Credentials belong only in the values of these headers and nowhere else in the destination. Once you save, the Console stops displaying those values and doesn't show them again.